A ferry operator has one connection to Claude per route office, and their deployment files look nearly identical. Setup of the newest MCP tunnel in Claude Enterprise fails. Two errors call for the same first move, a comparison with the tunnel's page under **Organization settings > Tunnels** in claude.ai, which an Owner opens.

For a 404 with `Tunnel not found`, compare the tunnel ID. Correct it if it differs. If it matches, the setup token belongs to another tunnel, so run setup with a new token.

For `Each tunnel has its own domain`, compare both the tunnel ID and the domain, and fix whichever is wrong. If both match, setup stored a wrong value, and the stored tunnel domain or ID has to be corrected.

On Docker Compose, the values are `TUNNEL_ID` and `TUNNEL_DOMAIN` in `.env`.